An AI transcription bot or a recording bot for Zoom takes three steps in the Zoom plugin for Claude: get the meeting, wait for the webhook, and connect to the real-time media stream. The skills involved are `zoom-rest-api` followed by `rtms`, and the pattern is RTMS. The plugin's event-subscription guide notes that RTMS offers very low latency for a specific meeting, at the cost of high setup complexity, the highest rating among the five patterns it compares.